# How Claude Code Telemetry Identifies Its Origin

Claude Code can export metrics and events through OpenTelemetry (OTel). Each export carries resource attributes, which are labels that describe the program and machine that produced the data.

| Attribute | Content |
| - | - |
| `service.name` | The kind of session |
| `service.version` | The software version |
| `os.type` | Operating system type, for example `linux`, `darwin` or `windows` |
| `os.version` | Operating system version string |
| `host.arch` | Host architecture, for example `amd64` or `arm64` |
| `host.name`, `host.id` | The machine's name and ID, off by default |
| `wsl.version` | WSL version number, present only on Windows Subsystem for Linux |

The meter name is `com.anthropic.claude_code`.

Two of these attributes depend on where the session runs. Terminal sessions report `service.name` as `claude-code` by default. Local, SSH and WSL sessions started from the Code tab in the Claude Desktop app report `claude-code-desktop` by default. A collector pipeline or dashboard that filters on `service.name = claude-code` therefore misses Code tab telemetry until `claude-code-desktop` is added to the filter.

The version attribute splits along a slightly different line. It normally holds the Claude Code version, but local Code tab sessions report the Desktop app version by default.

The person behind a session is identified separately. When Claude Code is authenticated via OAuth, its telemetry attributes include `user.email`. That address goes only to the OTel endpoint you configure and never to Anthropic. An organization that has a concern about the field should filter or redact it in its telemetry backend.